**I asked `claude-opus-5-6` for a huge guide, and `content` came back with only a thinking block. Did the text get lost?**

No, that can be the shape of a pause. With Resumable Messages (beta) enabled on the Claude API, `content` lists only the blocks that finished. Here the thinking block completed, and the response reached `max_tokens` inside the text block. These fields tell you how to continue:

```json
{
  "stop_reason": "max_tokens",
  "stop_details": {
    "type": "max_tokens",
    "resumption": { "type": "available", "token": "Er0BCkYIBxgC..." }
  }
}
```

The resumption token sits in `stop_details.resumption`, and the type `available` means that you can resume. Send the same request with the complete blocks and that token. The partial text shows in `incomplete_content`, for information only.